The `ant` CLI owns the control plane in the recommended division of work for Claude Managed Agents. Control plane here means creating and updating agents and environments, which are defined as version-controlled files and synced with `ant apply`. The other half, the data plane, belongs to application code: a PHP application creates sessions with `$client->beta->sessions->create`, passing the agent ID it has stored.